The `files` and `generated-files` path segments select between two Claude Compliance API downloads for Claude Enterprise chats. An ID from a message's `files` array goes to `/v1/compliance/apps/chats/files/{id}/content`, and an ID from `generated_files` uses `generated-files` in that position. Requests send the Compliance Access Key in `x-api-key` together with `anthropic-version: 2026-10-21`:

```bash
curl --fail-with-body -sS \
  "https://api.anthropic.com/v1/compliance/apps/chats/files/claude_file_01UaT9wBcDfGhJkLmNpQrSv7/content" \
  -H "x-api-key: $ANTHROPIC_COMPLIANCE_ACCESS_KEY" \
  -H "anthropic-version: 2026-10-21" \
  --output "dashboard_mockup_v1.pdf"
```

The key needs the `read:compliance_user_data` scope.